**Q: When I grade my Agent Skill's eval outputs, I treat the assertions as fixed and only look at the results. Should I be questioning the checks too?**

Yes. Review the assertions themselves while you grade, not just the results. Assertions are the pass/fail statements you wrote about the output, and they can be flawed in three ways:

- **Too easy:** they always pass, regardless of skill quality.
- **Too hard:** they always fail, even when the output is good.
- **Unverifiable:** they can't be checked from the output alone.

Note these problems as you come across them and fix them for the next iteration, meaning the next full pass through the eval loop.